**Selling API access to an EFS end customer**

A platform that sells API access to an end customer records that on the customer's user profile when creating it. This holds for Enterprise Frontier Safeguards (EFS), in beta, on Claude Models on Google Cloud (Google managed). A Python SDK call for such a customer:

```python
client = anthropic.Anthropic()

profile = client.beta.user_profiles.create(
    name="Example Co",
    policy_attestations={
        "efs_edc_20261119": {
            "type": "list",
            "eligibility_list_id": "elst_011CZkZEw1jJdr7oATSiWoB2",
        },
    },
    access_type="passthrough",
    workspace_id=workspace_id,
    betas=["platform-efs-attestation-2026-11-05"],
)
print(profile.id)
```

Here `workspace_id` is the default workspace's ID. The relevant setting is `access_type` with the value `passthrough`, named `accessType` in the Java and PHP SDKs and `AccessType` in C# and Go.